**Q: How many tools does the CircleCI connector give Claude altogether, and is there anything outside the runs, jobs and deploys stuff?**

The CircleCI connector on the Claude marketplace lists 24 tools in total. Most deal with runs, workflows, jobs and deployments, but five sit outside those groups:

```
download_usage_data
get_me
get_orb
get_orb_source
validate_config
```

Two of these match tasks the connector describes. Pulling usage data for cost and consumption analysis goes with `download_usage_data`, and helping validate a `.circleci/config.yml` setup goes with `validate_config`. The remaining three, `get_me`, `get_orb` and `get_orb_source`, round out the list for the CircleCI MCP Server.